Watching how usage per cost code moved hour by hour over a weekend fits within the Usage and Cost Analytics API's project grouping limits, provided the window is 3 days or shorter and only 1 project tag is grouped. A minute-by-minute view shrinks the window to 6 hours, again with a single tag. Neither view is supported once another dimension like `model` joins the grouping. The parameter is `time_bucket_width`, set to `1h` or `1m`, and setting it makes `ending_at` mandatory. This Claude Platform feature is in beta (header `analytics-usage-cost-2026-08-24`).